**I'm new to Plugins on the Claude Platform. I assumed that a member who owns a Plugin has to share it with the whole organization or keep it to themselves. Is that how it works?**

No, sharing with everyone is only one of three options. The documentation for List Plugin Shares, an endpoint in the Claude Platform's beta organization API, names three possible recipients for a share from the owner of a member-owned Plugin. The owner can give it to every member of the organization, to an RBAC Group, or to one member. A Plugin's owner can therefore pick a single colleague or a group as the recipient. Shares given to any of the three kinds of recipient are what `GET /v1/organizations/plugins/{plugin_id}/shares` lists.